At least 129,000 verified software vulnerabilities were uncovered between April and July 2026, according to reports that Anthropic relayed in its November 30, 2026 announcement on Claude Mythos 5.2 in AWS GovCloud (US). The reports did not come from every participant. They came from a subset of the organizations in Anthropic's earlier limited-access program for Claude Mythos models.